The sampling fields `top_p` and `temperature` get different handling in Claude's OpenAI SDK compatibility layer, which serves Claude models to OpenAI SDK clients. The layer hands `top_p` on to the model. It accepts `temperature` from 0 through 1, both ends included, and caps anything higher at 1. Claude 4.7 and later models and Claude Mythos Preview are stricter: they return a 400 error for a `temperature` below 1 or a `top_p` other than `0.99`. A request containing both fields also returns a 400 error.